**Why the oss-review skill errs toward flagging**

The ip-legal plugin in Anthropic's claude-for-legal GitHub repository includes a skill, `/ip-legal:oss-review`, that checks open source license compliance for a dependency list, a single library, or code about to be open-sourced. Its instructions set a decision posture, meaning a rule for what Claude should do when the answer is uncertain.

The core rule covers licenses that resist classification. If Claude cannot confidently place a license in a category, it is told to flag it as "needs review" and not to call it permissive.

The skill justifies this by comparing two kinds of mistake. Under-classifying license risk is, in its words, a "one-way door": a team that ships on the assumption that an unknown license is permissive ends up, months later, with a source-disclosure obligation or an injunction. Over-flagging is a "two-way door," because the attorney narrows the list in review.

The same posture applies to copyleft licenses, whose obligations depend on whether the way the software is deployed triggers them. When that analysis turns on a contested question, Claude is to flag the point for attorney review and surface the factors cutting both ways. The skill names three such questions: AGPL's phrase "interacts over a network," GPL-3.0's term "conveying," and the scope of LGPL linking.

Two items in the skill's pre-delivery quality checklist enforce the posture. Every dependency must have a classification, including transitive dependencies (those brought in by other dependencies) where they are available. Packages whose license is unknown must appear as flagged, not defaulted to permissive.